Deepak edits a gardening blog with three part-time writers. His older posts rarely link to one another, he cannot tell which outside sites link to him, and every Monday he scrambles to decide what the writers should cover next.

Those editorial jobs are among the tasks that the SEO & GEO & AEO Optimizer - Automations.app plugin lists on the claude.com marketplace. Its listing says the plugin audits backlinks, meaning links from other sites to his, and improves internal links between his own pages. It also plans content and drafts article briefs, which he could hand to his writers as assignments. Finally, the listing says it writes concise, source-backed answers. Deepak can take each problem to the matching task: the backlink audit for outside links, internal linking for the old posts, and content planning and briefs for the weekly schedule.